A developer of a chess-coaching app asks Claude Opus 4.5 to reason before recommending a move, and he also supplies the reply's opening words, `Best move:`. The calls succeed, yet his logs never show any reasoning block.

Two features of the Claude Messages API are interacting. His opening words are a prefill, an `assistant` message placed last in `messages`. The reasoning is extended thinking, requested by setting `thinking.type` to `enabled`. On Claude 4.5 and earlier models, sending both produces no error, but the API handles the request as if thinking were off. The response therefore contains no `thinking` block.

Since no error flags the conflict, the absent block is the symptom to look for. To use extended thinking, he removes the prefill, ends `messages` with a `user` message and describes the reply's format in the system prompt.